From a private Slack channel, @Claude's oncall memory (the shared workspace notes on how each team's oncall works) is read-only. A person who starts oncall setup there is asked to move. Since setup has to save the team's part into that memory, the claude-tag-oncall README tells teams to use a public oncall / monitoring channel when they run the plugin's setup skill, `oncall-init`.